**Some cells in my diligence-grid CSV start with a stray apostrophe. Is that deliberate?**

Yes, it is the CSV formula-injection defense, which the `diligence-grid` README in anthropics/claude-for-legal calls mandatory. Before writing, the `grid-writer` worker checks the first character of every cell against `=`, `+`, `-`, `@`, tab and carriage return. Any cell that matches gets a single apostrophe prefixed before it lands in the CSV. The check covers values, verbatim quotes, locations, document names and column labels. It guards against strings in counterparty-uploaded contracts that Excel and Sheets would otherwise execute as formulas when the deal team opens the file.